At a small accounting firm, the IT consultant is logging every staff member out of Claude one by one. The request for the firm's founder fails, and he wonders whether a more powerful key would get it through. He was calling Sign Out User in the Claude platform's beta organization Users API:

```
POST /v1/organizations/users/{user_id}/sign_out
```

The response had HTTP status 400 and the error code `cannot_sign_out_primary_owner`. That code means the member is the organization's primary owner, whom no API key or token can sign out. Switching credentials will not help. This differs from `cannot_sign_out_owner` (HTTP 403), which covers an owner or a member with owner permissions: in a Claude Enterprise organization, an API key with the `write:members` scope can sign those members out. The primary owner has no such exception.